A developer at a hotel chain has been asked to translate thousands of guest reviews and pull out common complaints. Her first plan involves a job queue, retry logic and careful pacing so she doesn't hit rate limits. None of the results are needed right away.

Anthropic designed the Message Batches API for developers like her: people who process vast amounts of data where real-time responses aren't necessary. Analyzing customer feedback and translating languages are two of the uses Anthropic names. The API processes queries asynchronously in groups called batches. Instead of managing complex queuing systems or worrying about rate limits, a developer submits a batch and lets Anthropic handle the processing. For the reviews, the queue and pacing code she planned give way to submitting the work as a batch.